Parallelization, in Anthropic's article "Building multi-agent systems: When and how to use them" (January 23, 2026), means running multiple agents at the same time in order to explore a larger search space than a single agent can cover. Anthropic says the pattern has proven particularly valuable for search and research tasks. Its core implementation has three steps: decompose a question into independent facets, run subagents on those facets concurrently, and then synthesize the results.